Features overview is the catalog of everything Claude can do on Claude Platform. Among the capabilities it lists are tools, context management and structured outputs, and those three are only a sample of the full set. The quickstart suggests it as further reading for developers who have made a first call to the Claude API and have become comfortable with the basic Messages API patterns.